**Tools ending in _search, _get, _count and _facets**

Four suffixes, `_search`, `_get`, `_count` and `_facets`, attach to each of six resource names (`dependencies`, `vulnerabilities`, `findings`, `third_parties`, `endpoints` and `services`) to form tool names like these:

```
services_search
findings_get
vulnerabilities_count
dependencies_facets
third_parties_search
endpoints_get
```

Every resource gets all four suffixes, so knowing the resource name is enough to work out its tool names. This scheme belongs to the tools listed for Miggo, the Claude marketplace's MCP (Model Context Protocol) server for Miggo's public API.